**Imports turn red across the project**

Owen, a computer science student, inherits a study-quiz generator that a classmate wrote in early March 2025. He bumps Anthropic's Java library from 0.7.0 to 0.9.0, and the editor reports that it cannot find many of the imported classes.

The cause is Anthropic Java SDK 0.8.0, released on 2025-03-13. That version made a breaking change: it moved classes into subpackages and shortened their names. A subpackage is a Java package nested under another, so both the import path and the class name can differ from what 0.7.0 code expects.

Owen fixes the project by updating each import to the class's new subpackage and replacing the old long names with the shorter ones. A later move to 2.0.0 (2025-05-22) would bring another breaking change to some class names.